**Constructor arguments of Python's `AnthropicBedrock`**

`aws_access_key`, `aws_secret_key`, `aws_session_token` and `aws_region` configure `AnthropicBedrock`, the Python SDK client for Claude on Amazon Bedrock's `bedrock-runtime` endpoint. The session token is for temporary credentials. The keys are optional, since default AWS credential providers such as `~/.aws/credentials` can replace them. Claude Opus 4.6, like other models numbered 4.6 or lower, doesn't support API version `2026-10-21` on Bedrock. The latest SDK sends that version by default, so install with `pip install -U "anthropic[bedrock]<2"`.

```python
from anthropic import AnthropicBedrock

client = AnthropicBedrock(
    aws_access_key="<access key>",
    aws_secret_key="<secret key>",
    aws_session_token="<session_token>",
    aws_region="us-west-2",
)

message = client.messages.create(
    model="global.anthropic.claude-opus-4-6-v1",
    max_tokens=256,
    messages=[{"role": "user", "content": "Hello, world"}],
)
print(message.content)
```